Claude for M365 does its work inside the Office app you are using, such as Excel, PowerPoint or Word. Because the Office app carries out that work, the contents of the file matter. Very large ranges, many shapes or heavy formulas can make the app slow down or stop responding. This is not unique to Claude: any heavy task in Office can have the same effect, whether or not Claude is involved.